# Design note: how the Claude apps gateway reaches its identity provider

The Claude apps gateway makes its own network requests to the identity provider (IdP), such as fetching the OpenID Connect discovery document and calling the token endpoint. Four settings in the `oidc` block of `gateway.yaml` shape those requests.

**Target.** `issuer` is the discovery base. The gateway accepts `http://` here, although HTTPS is what production should use. A local test IdP at `http://localhost:8081` is refused by the SSRF (server-side request forgery) guard, which rejects a loopback issuer until `CLAUDE_GATEWAY_ALLOW_LOOPBACK=1` is set in the environment of the gateway.

**Discovery location.** Normally the gateway derives the discovery address from `issuer`. When the IdP sits behind a proxy that rewrites the issuer host, `discovery_url` names the address to fetch instead. The path of that URL has to include `/.well-known/`.

**Route.** `use_proxy` sends the gateway's IdP requests through the forward proxy named in `HTTPS_PROXY` or `HTTP_PROXY`, and it honors `NO_PROXY`. A value of `false` keeps the requests direct. The field requires v2.1.227 or later.

**Trust.** For Keycloak or Dex behind corporate PKI, `ca_cert_pem` supplies the CA certificate. Its value is the PEM text, never a path, so a mounted file is pulled in through the gateway's `${file:...}` expansion. The certificate replaces all other trusted CAs rather than joining them, and that replacement applies to IdP requests only.

```yaml
oidc:
  issuer: https://dex.example.com
  client_id: claude-gateway
  client_secret: ${OIDC_CLIENT_SECRET}
  use_proxy: true
  ca_cert_pem: ${file:/etc/gateway/idp-ca.pem}
```